# Code review: deploying the Linked billing refresh sample on several replicas

A developer wrapped Anthropic's Python refresh sample for Linked billing (Claude Platform OAuth, beta), which renews each customer's OAuth tokens at `auth.claude.com`. This job runs every 15 minutes on three replicas:

```python
for connection_id in connection_ids:
    try:
        refresh_connection(connection_id)
    except RefreshOnHoldError:
        refresh_connection(connection_id)
```

**The interval is too long.** `refresh_connection()` refreshes when less than 10 minutes remain on the access token. Schedule it more often than every 10 minutes per customer.

**The retry is wrong.** `RefreshOnHoldError` means the refresh token must not be sent again, and later calls for that customer raise it too. The sample sets `on_hold` in the store before sending, so a crash can't cause a duplicate. Inspect `on_hold` and `hold_reason` on the record instead. One case needs action: if only the secret-store write failed, the sample has retried the write without refreshing again, and the error's `new_tokens` carries what to save.

```python
    except RefreshOnHoldError as error:
        if error.new_tokens is not None:
            save_tokens(connection_id, error.new_tokens)
```

`save_tokens()` and `load_tokens()` are yours to write for your secret store.

**The lock isn't shared.** The sample locks each customer from reading tokens through storing new ones, but that lock doesn't reach other replicas. Supply one that all three use.

**Refusals aren't handled.** The sample reports a `429` or a `503` refusal as an error and leaves the waiting to you. Neither revokes anything. A refusal is a `503` having both `retry-after` and a top-level `"type": "error"`; other `503` responses are ordinary `5xx` failures. Wait at least the `retry-after` time, or back off when a `429` omits it, then resend.

**Nothing pauses the loop.** After a lost refresh, other customers' refreshes need pausing on every replica, which the sample also leaves to you.